A small publishing house has finished a trial of automated session review for its copy-editing agents on self-hosted Claude Managed Agents. The developer wants the billed reviews to end today, and later wants the feature disabled on the server itself.

Risk detection, the feature that checks agents' recent sessions for risks, can be switched off at two levels. To stop the checks, the developer clicks **More actions** in the console and then **Turn off risk detection**.

To disable it on the server as well, the developer first resumes any paused agents that should run again, since the console can't do that afterward. Next, the developer sets `serve: false` under `risk_detection` in the settings file and applies the change. On Docker Compose, a `CMA_RISK_DETECTION__SERVE` line in `.env` overrides the file, so it has to be deleted, followed by the Docker Compose restart step.